**Q: I'm upgrading our .NET service to v13 of the Claude C# SDK. The compiler can't find `MessageParamContent`, and `ClearAt` has vanished from my beta user message. Are these related?**

Both come from v13 (API version `2026-10-21`) splitting the message types into one class per role. The content classes were renamed: write `MessageContentParam` wherever you had `MessageParamContent`, and `BetaMessageContentParam` wherever you had `BetaMessageParamContent`.

`ClearAt` kept its name, as did `OutputConfig`, but only `BetaSystemMessageParam`, the beta class for system messages, has those two properties. You won't find them on `BetaUserMessageParam` or `BetaAssistantMessageParam`, so remove them from code that builds beta user or assistant messages.